**Privacy and security in Brex's choice of Claude**

Brex, a financial platform for corporate cards, spend management, banking and travel, started exploring various AI models in 2023. Anthropic's case study of the company says Brex settled on Claude for two reasons: its technical capabilities, and the way Anthropic approaches model development and security.

David Horn, who leads AI at Brex, explained why the second reason carried weight. In his words, "What we've valued about Anthropic is not just their powerful models, but how they've positioned them for enterprise needs." Horn said that data privacy is always the first concern customers raise when he talks with them about AI, and he called it the critical foundation Brex must address before a discussion of capabilities can begin.

Where the model runs mattered as well. Brex already hosts its services and databases on Amazon Web Services (AWS), so software engineer Jin Shao described running Claude in Amazon Bedrock as a natural extension that maintained the company's security posture. According to Shao, the integration lets Brex control access through AWS Identity and Access Management (IAM) and keeps all data processing inside its existing security boundaries. Shao considered this essential for handling sensitive financial information.

Brex's enterprise growth made that fit a key consideration. The case study reported that Brex had grown its enterprise revenue 80% in the past year and was serving over 200 public companies.